**Custom tool call in Managed Agents, no `evaluated_permission` field. Safe to run?**

Not yet. On the beta Claude Managed Agents session event stream, a `BetaManagedAgentsAgentCustomToolUseEvent` without `evaluated_permission` shows no decision, and the server may have refused the call. A missing field is therefore not an approval.

Hold the call until a `session.status_idle` event lists its id in `stop_reason.event_ids`, and run the tool only then. That can take a long time or never happen, and neither case is a reason to run the tool anyway. If a result for that id that you did not send appears on the calling thread, the server has closed the call, and you should send nothing more for it.